**How do I describe a function and its arguments in Ruby so that Claude can call it as a tool?**

Write two classes with the Anthropic Ruby SDK. The input schema, which lists the arguments, subclasses `Anthropic::BaseModel`. The tool subclasses `Anthropic::BaseTool`, names its schema with `input_schema`, and implements `call`:

```ruby
class CalculatorInput < Anthropic::BaseModel
  required :lhs, Float
  required :rhs, Float
  required :operator, Anthropic::InputSchema::EnumOf[:+, :-, :*, :/]
end

class Calculator < Anthropic::BaseTool
  input_schema CalculatorInput

  def call(expr)
    case expr.operator
    when :+ then expr.lhs + expr.rhs
    when :- then expr.lhs - expr.rhs
    when :* then expr.lhs * expr.rhs
    when :/ then expr.lhs / expr.rhs
    else raise ArgumentError, "Unsupported operator: #{expr.operator}"
    end
  end
end
```

Each `required` line gives a field name and type, and `EnumOf` lists the allowed values. Inside `call`, read fields as methods, such as `expr.lhs`.